"Can this model answer without reasoning first, yes or no?" The engineer behind a garden center's plant-label generator wants her Python service to log that answer at startup, so that nobody has to look it up by hand when the configured model changes.

The Anthropic Python SDK gets it from the Models API. `models.retrieve` fetches the details of a model, here Claude Haiku 5.5:

```python
model = anthropic.Anthropic().models.retrieve("claude-haiku-5-5")

if model.capabilities:
    print("disabled:", model.capabilities.thinking.types.disabled.supported)
    print("between_tools:", model.capabilities.thinking.types.between_tools.supported)
```

The `if model.capabilities:` guard comes first, and the nested fields are read only inside it. Each `supported` field shows whether the model accepts that value for `thinking.type`, the Messages API setting that turns off thinking. `"disabled"` means no thinking at any point in the turn, and it's the value Claude Haiku 5.5 takes, at `high` effort or lower. Sending a value marked `false` returns a 400 error.